**Q: Has Anthropic written anything about getting better-looking UIs out of Claude? I'd like the title and date.**

Yes. The article is titled "Improving frontend design through Skills", and Anthropic published it on claude.com on November 12, 2025. Its stated aim is to give best practices for building richer, more customized frontend design with Claude and Skills. A skill, in Anthropic's usage, is a document of instructions and domain knowledge that Claude can load when a task calls for it. The article is filed under Claude apps, is listed as a 13-minute read, and works through example prompts for typography and themes before combining several design dimensions into one general-purpose prompt.